**Q: Our own Enterprise Frontier Safeguards application is still pending. Are we blocked from accepting the ZDR terms until it clears?**

A: You aren't blocked on that step. On Claude Platform, a vendor can accept the Platform Zero Data Retention terms before Anthropic approves it for Enterprise Frontier Safeguards. The approval is still a requirement for letting your end customers apply for zero data retention (ZDR), but you don't have to set Enterprise Frontier Safeguards up. Before accepting, separate your traffic into a ZDR workspace and a 30-day retention workspace, unless you use only a model for which Anthropic gave you a later date.